After a nightly data pipeline failed, an analyst asked Claude Code to pass the entire multi-megabyte log to the session in her second terminal. The send was refused, and the other session saw none of it.

She ran into the size cap of cross-session messaging, the Claude Code feature for sending text between a user's sessions (v2.1.224 or later on macOS, Linux and WSL 2; v2.1.234 or later on native Windows). Claude Code refuses a message to a session on the same machine once the message's serialized form passes about a million characters. The refusal names the exact sizes, and nothing reaches the receiving session, so there is no partial copy on the other side.

Since Claude writes each message itself, she can request the finding in place of the raw log:

```text
Summarize why the pipeline failed for the session in my other terminal
```